The inference hook for Claude Enterprise, which sends governed prompts to an organization's AI security server for an allow or deny verdict, runs on Anthropic's servers. Anthropic says that because the hook runs there, it applies across supported Claude products. For the same reason, nothing has to be installed on anyone's device for the hook to take effect.